Suppose you want Claude to read through a project, add a file that is missing, change another one, and then run a command, all from within VS Code. Reading, creating, and editing project files and running commands are four things Claude can do there. These abilities come with the Claude Code extension for VS Code.